A consultant's reporting tool must turn survey results into a slide deck and a spreadsheet. The developer has started writing his own instructions for producing Office files, along with separate notes on the firm's survey-scoring method.

Part of that work already exists. Skills attached to an agent in Claude Managed Agents (beta) are reusable packages of expertise, and they come in two types.

Pre-built Anthropic skills handle common document tasks: `pptx` for PowerPoint, `xlsx` for Excel, `docx` for Word, and `pdf` for PDF. Every workspace already has them, so nothing needs uploading. He can drop his Office instructions and attach `pptx` and `xlsx` through the agent's `skills` array.

Custom skills are the ones a developer authors and uploads to the workspace. The scoring method is specific to the firm, so it belongs in a custom skill.